After an intake interview, a law school clinic student has two pages of notes about a tenant whose landlord kept a deposit and changed the locks. He is tempted to paste in the story and ask what the client can sue for and how it would turn out.

The CoCounsel Legal plugin for Claude, which runs Westlaw Deep Research for CoCounsel Legal subscribers, is not meant for either request. Identifying causes of action a client could bring is outside its use because the skill researches what the law says, not whether a given set of facts states a claim. Applying law to a specific fact pattern is also excluded, since the skill researches legal questions in the abstract, not how the law would resolve particular facts.

He can instead ask about the elements or defenses of a claim in his jurisdiction.